**Q: Which file turns session events into chat messages in the assistant-ui Managed Agents quickstart?**

That job belongs to `lib/managed-agents/reducer.ts`. In the assistant-ui × Claude Managed Agents quickstart (`managed-agents/assistant-ui` in anthropics/claude-quickstarts), each conversation is backed by one Managed Agents session, and that session produces an event log as the spreadsheet analyst works. The reducer folds the log into the messages that assistant-ui renders in the thread. According to the project's README, an `agent.message` event becomes streamed text, and an `agent.tool_use` event becomes a terminal, search, file or diff card.